# Bug Report: The Ferry Assistant Ran Its Tool but Never Answered

**Component.** A Go service that uses the Anthropic Go SDK and Claude Opus 5.6, with one tool (an application function Claude can request) named `get_departures`.

**Symptom.** Logs showed the timetable lookup running, yet riders received no final reply.

**Cause.** The handler called `client.Messages.New` once, ran the lookup and returned. The output never went back to Claude.

**Fix.** The call now sits in an unbounded `for` loop:

```go
for {
	message, err := client.Messages.New(context.TODO(), anthropic.MessageNewParams{
		Model:     anthropic.ModelClaudeOpus5_6,
		MaxTokens: 1024,
		Messages:  messages,
		Tools:     tools,
	})
	if err != nil {
		panic(err)
	}

	messages = append(messages, message.ToParam())
	toolResults := []anthropic.ContentBlockParamUnion{}

	for _, block := range message.Content {
		switch variant := block.AsAny().(type) {
		case anthropic.TextBlock:
			println(variant.Text)
		case anthropic.ToolUseBlock:
			var response interface{}
			switch block.Name {
			case "get_departures":
				var input struct {
					Port string `json:"port"`
				}
				err := json.Unmarshal([]byte(variant.JSON.Input.Raw()), &input)
				if err != nil {
					panic(err)
				}
				response = GetDepartures(input.Port)
			}
			b, err := json.Marshal(response)
			if err != nil {
				panic(err)
			}
			toolResults = append(toolResults, anthropic.NewToolResultBlock(block.ID, string(b), false))
		}
	}
	if len(toolResults) == 0 {
		break
	}
	messages = append(messages, anthropic.NewUserMessage(toolResults...))
}
```

**Notes on the fix.**

- `GetDepartures` is the service's own function, `tools` is its tool list, and `messages` is the `[]anthropic.MessageParam` history that the caller maintains and resends on each call.
- One response may mix text blocks and tool use blocks, so the type switch handles both.
- Application code executes the tool, chosen by `block.Name`, after decoding the raw JSON arguments into a struct.
- Order matters in the slice: `message.ToParam()` goes in first, and the user message with the JSON-serialized results follows it.
- Every pass sends the same `Tools`. The loop exits when a response has no tool use block, which leaves `toolResults` empty.
- A rider's next question is added with `anthropic.NewUserMessage(anthropic.NewTextBlock(...))`.